A score approximately 30% better than alternatives stood out in a legal evaluation suite where single-digit improvements were the typical result. That suite belongs to Wordsmith, a legal technology company, and the score was Claude's, as reported in Anthropic's customer case study without a model version attached. The comprehensive evaluation covered 40 use case categories, and Wordsmith selected Claude after completing it.